**Doesn't the Anthropic SDK bundle its own HTTP layer?**

*I figured `@anthropic-ai/sdk` carried everything it needs, so it shouldn't matter whether my environment defines `fetch`. A colleague disagrees.*

Your colleague is right. By default, the Anthropic TypeScript SDK requires a global `fetch` function to be defined. To use a different implementation, you have two routes. In the examples, `my-fetch` stands for whichever module provides yours.

The first route polyfills the global:

```typescript
import fetch from "my-fetch";

globalThis.fetch = fetch;
```

The second hands the function to the client constructor:

```typescript
import fetch from "my-fetch";

const client = new Anthropic({ fetch });
```

Either one gives the SDK your implementation. If the existing function is fine and only its settings need adjusting, pass a `fetchOptions` object with `RequestInit` options instead.